While filling in `compose.config.yaml`, or `server.config` in a Helm values file, leave every credential out. Those places hold the YAML settings of a self-hosted Claude Managed Agents server, and credentials never belong there. Supply the credential through an environment variable instead, or let the server use the host's cloud-attached identity, meaning the identity that your cloud gives the machine where the server runs.